**Commit log, with commentary: a Go client for Claude Managed Agents**

Four commits from a sample repository show how its setup code changed.

**`deps: add Anthropic SDK`**
The dependency arrived through `go get github.com/anthropics/anthropic-sdk-go/v2`. The first file imported `context`, the SDK package `github.com/anthropics/anthropic-sdk-go/v2`, and `github.com/anthropics/anthropic-sdk-go/v2/option`, because it passed a client option.

**`auth: stop hardcoding the key`**

```go
// before
client := anthropic.NewClient(option.WithAPIKey("your-api-key"))
// after
client := anthropic.NewClient()
```

A literal key does not belong in the program. For local development the argument-free constructor is preferred, since it resolves credentials from the environment. `option.WithAPIKey` is for the case where one specific key must be injected. With no options left, the `option` import went away too.

**`env: set both limited-network fields`**
A Managed Agents cloud environment can use limited networking, described in Go by `anthropic.BetaLimitedNetworkParams`. Package managers and MCP servers are governed by two separate fields, so this commit set each one explicitly with an `anthropic.Bool(...)` value:

```go
OfLimited: &anthropic.BetaLimitedNetworkParams{
    AllowPackageManagers: anthropic.Bool(true),
    AllowMCPServers:      anthropic.Bool(true),
},
```

**`deps: move past 2.16.0, rename union field`**
A session names its agent through `anthropic.BetaSessionNewParamsAgentUnion`. This project's sessions ask for a specific agent version, which uses the typed field of that union. The field is the plural `OfBetaManagedAgentsAgents` in Go SDK 2.16.0 and earlier, and the singular `OfBetaManagedAgentsAgent` in later releases. The version bump and the rename therefore shipped in one commit.